**Q: Claude Tag sometimes doesn't post its reply in Slack when the session runs in our self-hosted environment. Is something missing from our runner image?**

Possibly. The reply reminder is a hook that the control plane supplies to the runner, and it has two requirements on the image. Run both checks inside it:

```bash
claude --version
python3 --version
```

The runner must be Claude Code v2.1.229 or later, because older runners ignore supplied hooks. The second command must succeed, because the hooks run `python3`. If both checks pass, confirm that no settings file turns hooks off, for example with `disableAllHooks`. Claude Code self-hosted environments, which run sessions on runners inside your network, are in public beta on Team and Enterprise plans.